Sana from Workday, a Claude marketplace plugin for working with Workday from Claude, includes five skills:

- `using-workday-design`
- `workday`
- `workday-agent-dialogue`
- `workday-onboard`
- `workday-tools-only`

Each one appears under "What's included" on the plugin's listing with a short description of what it is for or when it should be used.